`last_error` and `last_error_at`, under `delivery_health.traces` of the Anthropic Terraform provider's `anthropic_beta_telemetry_destination` resource, give the message and time of the most recent failed delivery to an OpenTelemetry destination. They always change together, and a later successful delivery doesn't clear them. If `last_success_at`, the time of the most recent successful delivery, is later than `last_error_at`, a delivery has succeeded since that failure.